Forty findings in a flat list are hard to triage. A drone-mapping company asked its Claude Sonnet 5 reviewer to report everything, and the engineers now want the worst items first. One of them proposes telling the model to drop whatever it is unsure about.

There is a way to get order without losing findings. The code-review prompt that Anthropic recommends for Claude Sonnet 5 ends by asking for two labels on each item:

```text
For each finding, include your confidence level and an estimated severity so a downstream filter can rank them.
```

A downstream filter is any later step that sorts or trims the list. With confidence and severity attached, that step can do the ranking while the model keeps reporting. Telling the model to drop doubtful items carries a risk, since Claude Sonnet 5 might follow such a bar faithfully and omit real bugs.